**`allowDevTools` in Claude Desktop**

`allowDevTools` is the setting to edit when turning Developer mode off in Claude Desktop. It sits in the file that opens from **Developer → Open Developer Config File**. While Developer mode is on, the file has this entry:

```json
"allowDevTools": true
```

Change `true` to `false` and save, or delete the file. Then quit Claude Desktop and reopen it. On that next launch, the **Developer** menu no longer appears.